**How to point a Claude Platform workspace at your own bucket**

On Claude Platform (the Claude API, set up in the Claude Console), Enterprise Frontier Safeguards (EFS, in beta) depends on customer-owned storage: Sealed Safety Data is kept in a bucket in your own cloud account. That bucket is called the Safety data bucket, and EFS requires one. Claude Platform accepts Amazon S3 or Google Cloud Storage for it.

1. **Connect the bucket.** Open the Data retention page in the Claude Console and add the bucket under **Storage destinations**. A bucket connected there is called a storage destination.
2. **Select it for the workspace.** Connecting and selecting are separate actions. Choose the storage destination under **Sealed Safety Data storage**, which makes it the workspace's Safety data bucket. Storage destinations are also what you select under **Safety Case and Transcript storage**; if the workspace uses both settings, select the same bucket for each.
3. **Watch for the first new object.** A new workspace, or one that had no bucket, usually begins using customer-owned storage within 10 minutes. It can take longer, so go by the object's arrival and not by the clock.
4. **Add 10 more minutes.** After the first new object lands, wait another 10 minutes before you run checks or move to production.

Expect Sealed Safety Data to be unreadable. It consists of prompts, responses and model reasoning encrypted in Anthropic's format, and owning the bucket doesn't give your team a way to read it. The form meant for your team is the Transcript, a readable copy of a prompt and response.